One rejected storage field blocks both in a single Admin API attach request for Enterprise Frontier Safeguards, which is in beta. When Anthropic refuses the bucket named for transcripts, the safeguards bucket in that request is not attached either. To get the safeguards bucket in place, resend the identical request minus the refused field, `transcripts_storage`. An accepted retry attaches `safeguards_storage` and nothing for transcripts. Acceptance is not guaranteed: the retry can come back with `transcripts_storage_required`, and in that case you need a bucket able to receive Transcripts and Safety Cases, or help from your Anthropic account team.